**Pair stops with signals in Claude agents**

A stop (a limit enforced by your code or the Claude API) and a signal (a count the model can see) work best together. Used alone, a stop cuts the task off with no answer. A signal by itself is no help when a call stalls. With the pair in place, the model sees the limit approaching and answers before the stop has to act, as when a clock shown to the model sits alongside a timeout in code.